**Code review: a script that prints Claude rate limits**

The pull request adds a Python SDK script that reads organization limits through Claude Platform's Rate Limits API, using an Admin API key from `ANTHROPIC_API_KEY`. The submitted version:

```python
import anthropic

client = anthropic.Anthropic()

for entry in client.organization.rate_limits.list():
    print(", ".join(entry.models))
    if "5.6" in entry.group.display_name:
        print(entry.limits)
```

**What works.** Iterating directly over `list()` is right, because the SDK pulls additional pages as the loop advances.

**Comment 1: `models` can be null.** Entries describe rate limit groups, and only those of type `model_group` list models. Anthropic's example response includes an entry with `group.type` equal to `"batch"`, `"models": null` and an `enqueued_batch_requests` limiter. The `join` would fail on it.

**Comment 2: `display_name` isn't always there.** That same batch group has no `display_name`, so the substring test has nothing to search.

**Comment 3: the label doesn't define membership.** In the example, Claude Opus 5.6 shares limits with Claude Opus 5.5 in a group labeled "Claude Opus 5.5". Its `models` value is `["claude-opus-5-5", "claude-opus-5-6"]`. A search for "5.6" in the label would skip the correct entry.

**Comment 4: the API can filter.** Passing a model ID or alias as `model` returns just the entry that holds it.

Suggested revision:

```python
for entry in client.organization.rate_limits.list():
    models = f" ({', '.join(entry.models)})" if entry.models else ""
    print(f"{entry.group.type}{models}")

for entry in client.organization.rate_limits.list(model="claude-opus-5-6"):
    for limit in entry.limits:
        print(f"  {limit.type}: {limit.value}")
```

The second loop prints each limiter through its `type` and `value` attributes instead of dumping the whole list.